Claude Haiku 5.5 is the only Haiku model listed as supporting programmatic tool calling, where Claude calls your tools from code in a code execution container. It works through the Messages API on the Claude API, Claude Platform on AWS, Claude Models on Google Cloud (Anthropic managed), and Microsoft Foundry (hosted on Anthropic). Claude Haiku 4.5 accepts the code execution tool versions `code_execution_20260120` and later, but it does not support programmatic tool calling.